# Why a variable can seem to have no effect in Claude Desktop local sessions

When an environment variable appears to do nothing in the Code tab of Claude Desktop, the cause decides the remedy.

**The version is too old.** Claude Code began passing exported variables to the commands it runs in v2.1.304, and earlier versions don't. Anyone on macOS or Linux who is missing an `export` from `~/.zshrc` or `~/.bashrc` should check the version that the session runs.

**The session is stale, or the value is defined twice.** For such an exported variable, the first remedy is a new session, and the second is to quit and reopen Desktop and then start a new session. A wrong value may come from a duplicate in a saved environment or the local environment editor, two places in Desktop that hold variables; change it there and start a new session. The last resort is to add the variable to a saved local environment and start from it, except for variables such as `PATH`, `CLAUDE_CONFIG_DIR`, and `API_TIMEOUT_MS`, which have separate instructions.

**Desktop supplies the value.** `ANTHROPIC_BASE_URL` is an example: for a user signed in with a Claude account, Desktop sets it to Anthropic's API host in local sessions. A gateway is reached through Desktop's third-party inference configuration.

**The model decides.** With adaptive reasoning controlling thinking depth, Claude Code ignores the number in a positive `MAX_THINKING_TOKENS`. Setting `CLAUDE_CODE_DISABLE_ADAPTIVE_THINKING` to `1` gives Opus 4.6 and Sonnet 4.6 a fixed thinking budget. No such mode exists on Opus 4.7 and later, Sonnet 5 and later, Haiku 5.5, or Fable models, which always reason adaptively.